More terminal tasks solved than Opus 5, in less than half the steps: one testimonial on the Claude Platform page reported this VS Code result for Claude Opus 5.5. The same testing also covered GitHub Copilot CLI, and across the two tools the testers ranked the token and step counts of Opus 5.5 "among the fewest" they measured.